`prompt_cache` is the object in Claude Code's status line JSON that summarizes how the session's main conversation is using the prompt cache. Claude Code builds it from the cache token counts in the API's responses, which is why it works on every provider. It first appears after the main conversation's first API response, leaves subagent requests out of its statistics, and requires Claude Code v2.1.251 or later.